Comparing a Maryland census tract with its county and with the state calls for tract-level numbers and medians to set beside them. Dozens of such metrics, with poverty, tenure, cost burden, rental vacancy, and permits among them, are offered together with state and county medians. They form Neighborhood Insights, one of the four capability areas of Maryland Community Compass.